**Badges for three unfamiliar message sources**

Ravi is adding a "who sent this" badge to the transcript viewer of his TypeScript Agent SDK app. Typed input is easy, but three values of `origin.kind` on user-role messages currently fall into a bucket he named "other".

The `SDKMessageOrigin` type defines each of them:

- `channel` marks a message arriving on a channel. Its `server` field names the source MCP server, so the badge can show that name.
- `coordinator` marks a message from a team coordinator in an agent team.
- `auto-continuation` marks a synthetic turn injected when the session continues without fresh user input, such as a command result that triggers a follow-up prompt.

Ravi gives each its own badge and shows `server` only for `channel`, the one kind that has the field. His app only reads these three kinds; setting them is left to Claude Code and Anthropic servers.